**I'm wary of switching to one of Claude Code's built-in output styles. Won't it replace the normal coding instructions and leave me with a different assistant?**

It won't replace them. Claude Code's Default style consists of the standard instructions for completing software engineering tasks, and all four of the other built-in output styles (Proactive, Concise, Explanatory and Learning) retain those instructions. Each one layers its own additional instructions on top. Concise, for instance, adds directions about leading with the result and dropping recaps, while Explanatory adds directions to include `Insight` blocks explaining code choices. The software engineering instructions underneath stay in place in every case.